**Timeline: Perplexity and the Claude model family**

This sequence follows Anthropic's customer story about Perplexity, which gives a calendar year only for the founding.

**2022: founding.** Perplexity started as a company that integrates large language models with internet information. Its product, a conversational answer engine, returns comprehensive and contextually relevant answers, with citations attached so that users can check the factuality of the sourcing.

**From launch onward.** According to Anthropic, Perplexity offered Claude models to power users' searches from the time it launched.

**As new models came to market.** Perplexity moved quickly to update its AI workflows and integrate the latest Claude models, and Claude 3.5 Sonnet was among them.

**At the time of the story.** Three models were in use: Claude 3 Haiku, Claude 3 Opus and Claude 3.5 Sonnet. Anthropic said that Perplexity employed them to optimize accuracy, performance and cost for both paying and non-paying users, and that they let the team add features and functionality with no compromise on cost. Aarash Heydari, an infrastructure engineer at Perplexity, said that integrating Anthropic's most advanced Claude models with Perplexity's RAG (retrieval-augmented generation) system was a "winning formula" for serving the needs of both groups.

**Looking ahead from that point.** Heydari said Perplexity was excited to work with Anthropic to customize the Claude 3 models further, tailoring their behavior specifically to Perplexity's service. He saw immense potential in using Claude as a base model.